**Q: If a task can be done well in several different ways, I figure plain written guidance beats a rigid script. Does Anthropic's advice on skills agree?**

A: It does. The skill-creator skill in Anthropic's financial-services repository describes degrees of freedom, meaning how specific a skill's direction to Claude is, and it calls text-based instructions the high-freedom form. It recommends high freedom in three situations: when multiple approaches are valid, when decisions depend on context, or when heuristics guide the approach. Your case is the first of these. Its analogy for high freedom is an open field, which allows many routes.